Since a refactor of the code that assembles its Claude calls, an aquarium-care helper has had some requests rejected. The log line reads only "failed", and the developer suspects that the app is now building something the API does not accept.

The Claude TypeScript SDK raises `Anthropic.BadRequestError` for a bad request. Giving that class its own branch, and printing `error.message` there, puts the details in the log:

```typescript
try {
  const response = await client.messages.create({
    model: "claude-opus-5-6",
    max_tokens: 16000,
    messages,
  });
} catch (error) {
  if (error instanceof Anthropic.BadRequestError) {
    console.error("Bad request:", error.message);
  } else if (error instanceof Anthropic.APIError) {
    console.error(`API error ${error.status}:`, error.message);
  }
}
```

The message is there to be read by the developer. The kind of failure is identified by the `instanceof` test, never by string matching on the message. `Anthropic.BadRequestError` extends `Anthropic.APIError`, so its check has to come before the general one.